At the end of planning a Zoom SDK upgrade, five deliverables are handed over. A matrix lays out the upgrade step by step, and a list gives the code and config changes for each hop, or version jump. A map pairs deprecated items with their replacements, notes cover risks and rollback, and a checklist describes the final target state. Together they form the final upgrade package in the Zoom plugin's SDK Upgrade Workflow (anthropics/knowledge-work-plugins).